The rfq-to-quote skill, part of the Claude for Manufacturing plugin, defines "stale" as a visibility change and never a status change. When a customer stops replying, the inquiry is surfaced to the estimator, but the skill does not cancel it, decline it, close it or mark it no-bid on account of the silence. Its reasoning is that letting an RFQ go quiet is how it ends up in the unbid book, and the unbid book is one of the metrics of the RFQ-to-quote chain itself.